**`claude-opus-5-5`, `claude-sonnet-5-5` and `claude-haiku-5-5` in the Anthropic Python SDK**

These three model names entered the Anthropic Python SDK in separate releases:

- `claude-opus-5-5` was added in version 1.8.0 (2026-09-22), together with inline tool definitions and MCP (Model Context Protocol) tool-list pinning, listed as beta.
- `claude-sonnet-5-5` was added in version 1.9.0 (2026-09-28).
- `claude-haiku-5-5` was added in version 1.12.0 (2026-10-07), along with typed computer and browser toolset tool calls.